A developer at a boutique bank is testing a deck-filling workflow, and the step that turns the slides into a PDF for checking stops with an error.

The pitch-deck skill in the Pitch Agent plugin of Anthropic's financial-services repository gives Claude three steps for a failed PDF or image conversion. First, check that LibreOffice is installed:

```
which soffice
```

Second, try the alternative command:

```
libreoffice --headless --convert-to pdf presentation.pptx
```

Third, if conversion still fails, open the file manually in PowerPoint or LibreOffice and export it.

The skill uses LibreOffice for validation but warns that it does not render PowerPoint files accurately and will mangle fonts, gradients, shape positions and text wrapping. A successful conversion therefore still needs a review in Microsoft PowerPoint before distribution.